# The clocks of Claude API span export, from seconds to a day

Exporting OpenTelemetry spans from the Claude API to a destination (a registered OTLP/HTTP endpoint) runs on three time scales. Knowing them tells you how long to wait before concluding that something is wrong.

## Seconds: a single delivery

Two 5-second limits apply to each request. The endpoint has 5 seconds to complete the TLS handshake and 5 seconds to send its response headers. The delivery as a whole times out after 10 seconds, and any resend counts against that total.

## About a minute: status and changes

The **Delivery** column on the Claude Console's OpenTelemetry settings page can lag by up to a minute. It shows **Healthy**, **Failing**, **No data** or **Disabled**. **No data** says that the API hasn't attempted a delivery yet, while **Disabled** says that the destination receives no spans, with the reason available on hover.

Changes take a similar time. After you disable or delete a destination, deliveries stop within about a minute. After you repair a disabled destination, check it with **Send test** and click **Enable**, export restarts within about a minute.

## About a day: fallback and shutdown

Requests are normally gzip-compressed. When an endpoint answers a compressed request with `400`, `406`, `415` or `422`, the API resends those spans uncompressed at once and usually keeps that destination's requests uncompressed for about a day.

The other long clock is 24 hours. If every delivery fails for that long, the API disables the destination. A `3xx` redirect from the endpoint also gets it disabled. Spans produced while it is disabled are dropped, and enabling the destination doesn't bring them back.